The `/semester-handoff` skill, from the legal-clinic plugin in Anthropic's claude-for-legal repository, describes its written memo as the record of a case handoff and says that it does not replace a conversation. Where feasible, the outgoing student should also talk with the incoming student. The skill's reasoning is that a memo captures facts, whereas a conversation carries judgment and relationship context that a memo cannot.